**Q: My understanding is that the review tags in ip-legal output aren't something I can strip out with the customize command. True?**

True. The `/ip-legal:customize` skill, in the ip-legal plugin of Anthropic's claude-for-legal repository, tells Claude to flag guardrail degradation. It describes three markers as load-bearing and says not to remove them: the `[review]` flag, source attribution tags, and the `[verify]` tags on cited authorities. The skill gives clearance confidence on `/clearance` output the same load-bearing status and says not to suppress it. The plugin presents every output as a draft for attorney review, and its citations are tagged by source so a lawyer knows which came from a research tool and which need checking.